**How do breakdown diagnoses get into the morning report, and what if the machine is still down?**

Downtime records from the `breakdown-diagnosis` skill append into the downtime log and the exceptions of `daily-production-report` with no transformation step. Both skills belong to Anthropic's Claude for Manufacturing plugin. The record's contract governs how it is handled:

- An ongoing outage has a null duration rather than zero.
- A safety flag leads with its `safety_reason`.
- An advisory cause is attributed as proposed rather than established, with its `technician_step` beside it, for example *"proposed; technician step skipped"*.

Before a diagnosis record goes anywhere, the report skill also has Claude check its `safety_flagged` field.